**My Claude prompt looked rock solid every time I tried it, and then it started falling apart soon after launch. Why does that happen?**

This is a familiar pattern. Once a prompt is deployed to production, users interact with it in ways you never anticipated. Your own limited testing covered a small set of inputs, while production brings the full variety of real-world inputs, and a prompt that seemed solid on the first can quickly break down on the second.

Prompt evaluation, which measures a prompt's effectiveness through automated testing, is aimed at this problem. Scoring the prompt in an evaluation pipeline over a broader range of test cases helps you identify weaknesses before they become production issues.